**Cache misses that follow a changed token allowance**

Prompt cache matches can be lost in a Claude agent loop even when the conversation history is resent untouched. One cause is a token allowance whose value differs from the earlier request, since entries cached under the old number no longer fit the rendered prompt. Raising the total once has this effect, and lowering the carried-over remainder after every response repeats it, invalidating whichever cached prefix holds that value. The fields involved are `task_budget` and `task_budget.remaining`, from the Messages API task budgets beta (`task-budgets-2026-03-13`).